**Managing a plugin after a member publishes it in Claude**

Once a member has published a plugin to a Claude Team or Enterprise organization, an Owner may need to change its availability or remove it. Both jobs happen where the organization's other plugins are listed: availability is set there, and the plugin's menu offers deletion. That place is the **Inventory** tab of **Plugins & skills** in **Organization settings**.